**Q: I set a repo to Read-only in our Claude Tag bundle, yet Claude opened a pull request on it from a channel. Shouldn't the stricter setting win?**

No, the stricter setting doesn't override a more permissive one. A **Read-only** level applies only where no other grant gives Claude write access to the repository. If another grant that applies to the channel gives it at **Read and write**, or covers it through the **Every repository in** option, the repository stays writable in that channel.

Look for a second grant, such as another bundle or a repository picked on the GitHub page for a place that covers the channel. The channel's page under **Claude's access > Channels** marks the repository **Read-only** when nothing applying to that channel allows writes.